**Get Skill with curl on the Claude API**

Get Skill, a beta endpoint of the Claude API, is called at `api.anthropic.com` with the skill's ID in the path. This curl command retrieves the skill whose ID is stored in `$SKILL_ID`:

```bash
curl https://api.anthropic.com/v1/skills/$SKILL_ID \
    -H 'anthropic-version: 2026-10-21' \
    -H "Authorization: Bearer $ANTHROPIC_API_KEY"
```

The request sends `anthropic-version: 2026-10-21` and passes the API key as a bearer token in the `Authorization` header. A successful call returns a `BetaSkill` object.